For meeting-related work in Claude, one marketplace integration supplies six tools: `list_meetings`, `get_meeting_by_id`, `share_meeting_report`, `create_meeting_agent`, `search_meeting_agent` and `open_microphone_recorder`. They form part of a set of 15 tools in total, with the remainder dealing with folders. The integration that names them in its Claude marketplace listing is Read AI, an AI meeting notetaker and meeting intelligence platform.